Aiko has just joined a travel company as privacy counsel and added the Privacy Legal plugin from the Claude marketplace. The plugin doesn't yet know how her office works, and she is unsure where to begin.

The starting point is the plugin's `cold-start-interview` component. According to the marketplace listing, it learns the user's privacy practice and writes a file called CLAUDE.md from three documents: the user's policy, their Data Processing Agreement (DPA) template, and a reference Privacy Impact Assessment (PIA). Aiko should have those three ready when she runs it. The listing says to use the interview on first run, which is her case, and also when CLAUDE.md is missing or has placeholders. If she later found the file gone, or still holding placeholder text, the same interview would be the component to use.